**Q: I'm on a Team plan, and Claude Code started a session without being able to fetch web pages. Nobody disabled anything. What happened?**

One possible cause is that your organization's policy didn't load when the session started. Claude Code 2.1.285, released on September 29, 2026, changed Team and Enterprise sessions to withhold the WebFetch tool until the organization policy loads, if that policy couldn't be loaded at startup.

The same rule applies to sessions whose sign-in plan Claude Code can't determine. The hold is tied to the policy: WebFetch is withheld only until the organization policy loads, and the trigger is a failure to load that policy at startup.